**What do the entries in a Claude Tag Bundle's target list look like, and what kinds are there?**

There are two kinds. Every target, which is one attachment of a Bundle (a named set of access), has a `btgt_` ID, a `created_at` timestamp and a `type`. Type `slack_channel` carries an `slch_` ID in `slack_channel_id`. Type `slack_workspace` carries an `slws_` ID in `slack_workspace_id`, and it also covers that workspace's channels:

```json
{
  "type": "slack_workspace",
  "id": "btgt_011CZkZuMc3dVk7xQpGw9StZ1CZkZxRe6gTk9uNyVs4adJ",
  "slack_workspace_id": "slws_011CZkZnWa7xPc3uJfZe5LgT",
  "created_at": "2026-09-12T08:17:02Z"
}
```

The Claude Tag API is a beta for Claude Enterprise organizations only.